Token mass is the number of tokens a prompt edit adds, and a cost-saving edit to a Claude prompt should be charged for it at the real cache-adjusted price. A standing directive rides every request, so its saving has to net positive against its own mass. One measured 650-character directive produced exactly the predicted behavior change and still only tied on cost, because the mass it added to each request canceled what it saved.